An invoice that shows up partway through a Claude Team plan billing cycle means that an owner added members or upgraded seats. Anthropic bills those changes immediately instead of waiting for renewal. The amount is prorated, meaning it covers only the time left in the cycle when the change was made, which is why it comes in below the full seat price. On Team plans bought directly on the web, this document is called a seat change invoice.